**I think the Tineo plugin for Claude has tools for handling friend requests. Is that so?**

It does. Tineo is a travel-planning service for organizing and sharing plans with friends, and its Claude plugin includes six friend-management tools, which are named operations available to Claude:

- `friend_request_send`
- `friend_request_accept`
- `friend_request_decline`
- `friend_request_resend`
- `friend_requests_pending`
- `friends_list`

Watch the spelling if you refer to them by name. Four use the singular prefix `friend_request_`, while `friend_requests_pending` uses the plural "requests" and `friends_list` uses the plural "friends". Using the plugin requires a Tineo account.